`microsoft-search-terms-waste` looks for wasted spend in a Microsoft Advertising (Bing Ads) account. The skill belongs to Microsoft Ads Skills by PaidSync.ai, which is listed as a plugin in the Claude marketplace. Its findings include search terms that cost money and never convert, irrelevant themes grouped by word, and weak syndicated search partner sites.